`artifactsClaudeEnabled`, `artifactsConnectorsEnabled`, and `artifactsDesignSystemsEnabled` were added for third-party (3P) deployments in Claude Desktop v19.9903.0 (2026-12-10). Setting `artifactsClaudeEnabled` to `false` stops live artifacts from asking Claude. Setting `artifactsConnectorsEnabled` to `false` stops them from calling people's connectors. The third key, `artifactsDesignSystemsEnabled`, is in beta, and `false` means people can't add or pick a design system for Design and Slides.